Every month, the organization owner at a biotech lab clicks through claude.ai to clear Claude's data from finished experiment channels in Slack. The lab's IT developer would like to script the chore but wonders whether code would produce the same result as the manual steps.

It would. The Claude Tag API has a channel removal operation, and it makes the same removal that an organization owner makes in claude.ai: it deletes data such as the channel's settings, sessions, and memory from Claude Tag.

Two conditions apply before any script is written. The Claude Tag API is available to Claude Enterprise organizations only, so the lab must be one. The API is also in beta, with the beta header `experimental-claude-tag-2026-10-21`. A removal can't be undone, so the script should receive only channels that someone has reviewed.